Some projects need a Google Cloud support case before they can share Claude Opus 5.6 prompts and responses with Anthropic on Claude Models on Google Cloud (Google managed). For these projects the default is that data sharing is blocked, and the case asks Google Cloud to permit it. The projects affected are the ones protected by VPC Service Controls.